# Troubleshooting an analytics workflow in Claude Cowork

These entries cover friction that analysts can meet when they use Claude Cowork to answer data questions from the business.

**I keep copying questions out of Teams and pasting answers back.**
Set up the Microsoft 365 connector. Cowork can then fetch the stakeholder's question from Teams or email and post the answer as a reply. Connectors, which let Cowork work directly with your systems, are configured under Customize → Connectors, and you stay in control of permissions and access.

**I want my naming conventions to carry over from one question to the next.**
Create a Cowork project from your analytics working folder, the one that holds your schema export or dbt models, metrics library and data dictionary. A project keeps the naming conventions and the certified-metric list attached, which is worthwhile if you field ad-hoc questions regularly.

**The draft doesn't read like our usual answers.**
Put an example that you like into the working folder. Cowork matches its structure and voice.

**I can't tell which part of the draft to check first.**
Add the words "flag anything you're not confident about" to your prompt. The flagged items show where to start your review.

**Two analysts gave the business different numbers.**
Share one customized `/write-query` skill across the team. This Data plugin skill writes the SQL and answers the business question, and a customized version carries your warehouse model, certified metrics and answer format. Once it is shared, every analyst queries against the same definitions, and the number is the same regardless of who was asked.